An operations engineer at a hotel-booking company is reconciling invoices. Her team's self-hosted Claude Managed Agents server now reviews the sessions of its concierge agents each day, and she is trying to work out whose bill carries the charges for that reviewing.

The reviews belong to risk detection, the self-hosted Managed Agents feature whose checks review agent sessions. Each review calls Claude Haiku 5.5 through the server's inference provider, meaning the provider through which the server makes its model calls. The inference provider is the party that bills the company for those calls.

She should look for the charges in the inference provider's billing. For a cross-check, an administrator can open the **Risk detection** page, which shows what the last completed check cost. The model's rates on the Claude API are listed on the Model pricing page.